Marcus owns a pet supply store and likes the idea of preparing his Omnisend marketing in Claude, but he has one worry. He wants to read and correct everything himself, and he wants to choose the moment when a campaign goes out or an automation starts running.

Omnisend MCP, available in the Claude marketplace, describes a workflow in that order. Its listing says: "Review and edit your drafts, then decide when to send campaigns or activate automations." The drafts come first, and the user looks them over and changes them. The decision about timing comes afterward and belongs to the user. For Marcus, that means creating a campaign or an automation from Claude, reviewing the draft, editing the parts that he wants changed, and then deciding when to send the campaign or activate the automation.